`AsIChatClient` exposes an `AnthropicClient` from the Anthropic C# SDK as an `IChatClient`, the interface defined in `Microsoft.Extensions.AI.Abstractions`. The call takes a model name, here `claude-opus-5-6`. Chaining `AsBuilder()`, `UseFunctionInvocation()` and `Build()` onto it produces a chat client for the Claude API with function invocation enabled.

```csharp
using Anthropic;
using Microsoft.Extensions.AI;

AnthropicClient client = new();

IChatClient chatClient = client.AsIChatClient("claude-opus-5-6")
    .AsBuilder()
    .UseFunctionInvocation()
    .Build();
```